**If someone does marketing work inside a project tagged with Legal's cost code, does Claude catch it?**

No. Projects and project tags in Usage and Cost Analytics API reports are self-reported. People pick the claude.ai project they work in, and people pick the tags on that project, a tag being a key and value such as `cost_code` and `CC-4410`. Claude doesn't check whether the work belongs to the project or to the tag.

In your example, the usage counts toward the value the project carried at the time, which is Legal's code, whatever the work was about. Account for that before charging costs back from these figures. Grouping by project and by project tag is in beta, for Claude Enterprise organizations with access to project tags.